A price-comparison agent clearly pulled several retailer pages during a run, as its transcript shows. Still, the page-retrieval counter in the totals says zero, and the developer is about to file a bug.

That zero is expected in Claude Managed Agents (beta on the Claude API and Claude Platform on AWS). The session's `usage.server_tool_use` object counts server-executed tool requests for pricing purposes:

```json
{
  "server_tool_use": {
    "web_search_requests": 3,
    "web_fetch_requests": 0
  }
}
```

Each web search request is priced into the session's list cost, its consumption at public list rates, so `web_search_requests` carries a real count. Web fetch requests have no per-request charge and aren't metered, so `web_fetch_requests` reads `0`.

To see what the agent actually fetched, a Developer or Admin can read the tool calls, with inputs and results, in the Claude Console's session viewer transcript.